**How would I build a queue of connectors that staff are still waiting on, with the names of the people who asked?**

Combine two Connectors API reads. `GET /v1/organizations/connector_requests` returns one entry per connector that current members asked for, with its status (`pending`, `approved` or `denied`) and who decided; appending `/{directory_connector_id}` addresses a single connector. Keep the `pending` entries, then for each one call:

```http
GET /v1/organizations/connector_requests/{directory_connector_id}/requesters
anthropic-beta: ce-connectors-2026-09-16
```

That path gives one entry for each time a current member asked, so count entries as asks and not necessarily as distinct people. The beta header is needed on every request. The Connectors API is in beta for Claude Enterprise organizations and isn't offered with HIPAA readiness enabled.